In the `ant` CLI, `ant messages create` accepts a JSON outputs request written as YAML after `<<'YAML'`. JSON outputs make Claude's response follow a schema. The YAML nests `format:` under `output_config:`, then gives `type: json_schema` and a `schema` with its properties, a `required` list and `additionalProperties: false`. The JSON comes back in the response's text content block.

```bash
ant messages create <<'YAML'
model: claude-opus-5-6
max_tokens: 1024
messages:
  - role: user
    content: John Smith wants to schedule a demo for next Tuesday at 2pm.
output_config:
  format:
    type: json_schema
    schema:
      type: object
      properties:
        name: {type: string}
        demo_requested: {type: boolean}
      required: [name, demo_requested]
      additionalProperties: false
YAML
```